A team making a market research agent already gives Claude basic search tools. Their questions need many search steps, and the team lead wants measured evidence before changing how the agent calls those tools.

Programmatic tool calling on the Claude API, where Claude calls tools from code it runs in a code execution container, has been measured on similar work. BrowseComp and DeepSearchQA are agentic search benchmarks that test multistep web research and complex information retrieval. On benchmarks such as these, adding programmatic tool calling on top of basic search tools raised performance by an average of 11 percent and used 24 percent fewer input tokens.

To try it on their own questions, the team adds the code execution tool at version `code_execution_20260120` or later and sets `"allowed_callers": ["code_execution_20260120"]` on their own tool definitions.